The delegation message, also called the task message, is the summary Claude writes when it hands work to a Claude Code subagent. Any subagent other than a fork begins with a fresh, isolated context window and works from this message. It doesn't see your full conversation history, the skills you have already invoked, or the files Claude has already read. In auto mode, the subagent can also receive copies of your recent messages.